Dmitri maintains a typed wrapper around the HTTP calls his team makes to Anthropic. He is adding a lookup for encryption key records and wants to name the return type properly instead of calling it "key thing".

The lookup is the Claude API's Get External Key endpoint, a beta organization endpoint:

```
GET /v1/organizations/external_keys/{external_key_id}
```

It returns a `BetaExternalKey` object. That object is a CMEK external key config belonging to the caller's organization: a record that describes an external key and its provider settings. In the example 200 response it has `"type": "external_key"` and a `provider_config` pointing at an AWS KMS key. Dmitri names his type `BetaExternalKey` and notes in its comment that each successful call yields a single config, and that the config belongs to the organization making the request.